**Reading a Zoom Rooms scope string**

A scope such as `zoom_rooms:update:room_settings:master` splits into four parts: the prefix `zoom_rooms`, an action, a resource and a level. Four actions appear (`read`, `write`, `update`, `delete`) along with two levels (`admin`, `master`).

```text
zoom_rooms:delete:room:admin
zoom_rooms:read:account_profile:master
zoom_rooms:write:calendar_resource:admin
```

This pattern covers the scopes listed for the Zoom Rooms, Zoom Rooms Account and Zoom Rooms Calendar endpoints. The endpoint-to-scope mapping comes from `granular-scopes.md`, an OAuth skill reference shipped with the partner-built Zoom plugin in Anthropic's knowledge-work-plugins repository on GitHub.